An application written in Python or TypeScript may need Claude built into it, with every message delivered to the application's code. Claude Code's `/export` command doesn't serve this purpose, since its output is a rendered transcript for people, and `claude -p` with JSON output is meant for running Claude once and capturing the result. For receiving each message programmatically inside the app, use the Agent SDK.